Yesterday Farid repaired a broken telemetry address in the custom manifest that his engineering consultancy uses for the Claude add-ins on Google Cloud Vertex AI. Long-time users still send no traces, and he is drafting a message to tell them what to do.

In a direct-provider deployment of Claude for M365 (the Claude add-ins for Excel, PowerPoint, Word, and Outlook), the `otlp_endpoint` of a custom OpenTelemetry collector can come from the manifest URL or from an Entra ID claim. A correction made in either place reaches users who are already connected only after they log out and sign in again.

Farid's message should carry a warning: logging out deletes a user's saved Outlook conversations and writing style. An address set in a bootstrap endpoint response behaves differently, since its correction takes effect when the add-in next loads or at its next scheduled call.